**Listener removal: the last step of the Zoom Virtual Agent web lifecycle**

Removing event listeners is the sixth and final step of the Zoom Virtual Agent web lifecycle described by the virtual-agent skill of the Zoom plugin, a partner-built Claude plugin in the anthropics/knowledge-work-plugins GitHub repository. The skill's wording is "Remove listeners during page teardown." It is the counterpart of step three, where event listeners are registered once the page has waited for `zoomCampaignSdk:ready` or `waitForReady()`.